A budget forecast that multiplies last quarter's token counts by a new model's prices can come out too low. This happens when the counts were taken on a model before Claude Opus 4.7 and the workload is moving to Claude Fable 5, 5.1 or 5.2 or Claude Mythos 5, 5.1 or 5.2. Context window checks have the same problem. Usage and billing on those six models follow the tokenizer that arrived with Claude Opus 4.7, which counts roughly 30 percent higher depending on content. Fresh numbers come from the token counting endpoint, called with the destination model's ID.